**Uploading a SKILL.md file with an HTTP request**

A developer uploading a skill for Claude over HTTP sends a POST to `https://api.anthropic.com/v1/skills`. In Anthropic's example from November 19, 2025, three headers accompany it: `x-api-key`, `anthropic-version: 2023-06-01`, and the required beta header `anthropic-beta: skills-2025-10-02`. Two form fields carry the title and the file:

```
-F "display_title=My Skill Name" \
-F "files[]=@my-skill/SKILL.md;filename=my-skill/SKILL.md"
```

This route belongs to the Claude Developer Platform and is called the Skills API.